**One Claude Enterprise org or several? What's the rule?**

Run one organization (the boundary around your members, groups, settings, and data) unless one of three situations is true of your company:

- Business units need separate contracts with Anthropic, which means more than separate cost centers on one bill.
- You run distinct identity providers that can't be joined into one shared sign-in.
- One part of the company must be walled off from another's data, by regulation or contract.

When none of these applies, a single organization keeps your controls in one place and lets groups handle the internal separation. Every later rollout decision then gets made once instead of once per organization.